Roughly 105,000 input tokens went into the request when Anthropic's example legal summarization prompt was run on its sample sublease agreement. That count held for both models tested, Claude Haiku 5.5 and Claude Opus 5.5. Set against the character length, the count gives the ratio used in Anthropic's cost estimate for those two models: about 1 token per 2.8 characters. The ratio describes that prompt and that agreement on those models.